**Claude Sonnet 5.5 in Claude Code**

Claude Sonnet 5.5, model ID `claude-sonnet-5-5`, was added to Claude Code in version 2.1.284, released September 28, 2026. With that release it became the default Sonnet model on the Anthropic API. The model came with a 1M context window and was priced at $2/$10 per Mtok (million tokens). Its cache reads were listed at $0.20/Mtok, a rate that belongs to Sonnet 5.5 specifically, because cache read prices differ from model to model.